# Customer-managed keys on AWS, GCP, Azure and Claude Platform on AWS

The `anthropic_workspace` data source in the Anthropic Terraform provider exposes `compartment_id`, the identifier of a Workspace's encryption compartment. What an organization does with that value when it configures a customer-managed encryption key (CMEK) depends on where the key lives and which platform the organization uses.

**AWS KMS.** For a key that isn't bound to a user profile, the `compartment_id` value goes into the KMS key-policy condition, which scopes the key to that compartment.

**GCP and Azure.** Anthropic enforces the compartment binding automatically, so the key configuration does not need to reference `compartment_id`.

**Organizations outside Claude Platform on AWS.** The required key configuration, described in the CMEK integration guide, includes a separate value that is used during key validation.

**Organizations on Claude Platform on AWS.** No separate validation value exists here. The organization's own key is validated against the Workspace's own `compartment_id` at the time it is attached. If the key policy uses the compartment condition, the value must be added to the policy before the key is attached. Because validation happens on attachment, a key-policy problem is reported as an error on the request that sets `external_key_id`, the field that names the Workspace's key configuration.

Claude Platform on AWS also sets rules for the key itself. For an AWS KMS key, `external_key_id` is the key's ARN. The organization's own key must be a single-Region key in the same Region as the Workspace, and a key held outside the Workspace's AWS account can be attached only by updating an active Workspace.